Three resource files of 12 MB each add up to 36 MB, too much for one custom Agent Skill on the Claude API even though none is large alone. What counts is the sum of everything in the bundle, from `SKILL.md` to scripts and resources, at uncompressed size, so a smaller zip archive does not change the outcome. The constraint is the Skill upload size limit of 30 MB.